**Field reference: reading a `registration_pending` response**

An upload to the Claude Platform Plugins API can return `503` with `error_code: "registration_pending"`. The files were stored, but the server did not finish registering the version's skills with claude.ai, which is the step that makes them usable by members. The error occurs only for a plugin that is not pinned (setting `served_version_id` pins a plugin). Another upload of the same files reruns the registration. It also stores an identical version that is normally served at once, so content scanning can take the plugin away from members.

**`details.plugin_id`** matters after Create a plugin. The plugin exists under this ID, so upload the files as a version of it. Repeating the create returns `409 plugin_name_taken`.

**`details.plugin_version_id`** matters after Create a version. It identifies the version that was stored. Send the same request again.

**`retry-after`** sets how long to wait before resending Create a version, when the header is present.

**`x-should-retry`** depends on which response carries it. On the first `registration_pending`, upload again even when it is `false`. On a re-upload that also returns `registration_pending`, it decides the next step. A value of `true` marks a temporary failure: wait for `retry-after` and upload again, within a limit of your own, since each upload adds a version. A value of `false` means stop.

**`request_id`** is what you give support after that `false`.

A scan of the first version that is still `processing` does not hold back the re-upload for either endpoint. Once an upload succeeds, continue with the version in that response.